The wait limit on a pending programmatic tool call is about 4 minutes. In programmatic tool calling on the Claude API (code execution tool `code_execution_20260120` or later), Claude's code pauses at each call to one of your tools until your application sends the `tool_result`. Once the limit passes with no result, the call raises a `TimeoutError` inside the running code. Two measures help prevent it: implement timeouts for your own tool execution, and consider breaking long operations into smaller chunks.